`cc-plugin-sec-default` is the built-in Claude Code mod that guards what your organization manages from the mods a user installs. Mods are plugins whose event handlers run inside Claude Code with the user's permissions. The guard works in sessions where it loads. A user can't turn it off; an administrator sets the order in managed settings.